**With the `developer` role on self-hosted Claude Managed Agents, am I expected to create my own environment before running a session?**

No. Creating environments on a self-hosted Claude Managed Agents server is the administrators' job. What your role gives you is visibility: anyone with the `developer` or `user` role sees every environment in the console, so you pick from the ones that already exist when you start a session.

Workers are what run a blank agent's built-in tools, such as `bash`, so you want an environment that a worker is polling. Administrators can see an environment's workers on its **Workers** tab, so ask one if you aren't sure which to use.